Claude Code's Bash sandboxing, which has the operating system limit file writes and network hosts for Claude's shell commands, doesn't catch every shell command. Some can run unsandboxed while it is on. Examples include commands you exclude, commands Claude retries outside the sandbox, commands you type after `!` at the Claude Code prompt, and commands Claude runs when sandboxing fails to start.